**I'm writing an on-call runbook entry titled "access denied" for our Claude API integration. Which single status code should it key on?**

One code won't cover it, because the Claude API spreads access problems over three:

- **403 `permission_error`:** the organization or workspace that the credential belongs to isn't allowed to perform the operation.
- **404 `not_found_error`:** the normal response when the organization cannot use the requested model.
- **400 `invalid_request_error`:** the organization isn't enabled for a beta named in the `anthropic-beta` header. The message reads ``Unexpected value(s) `<value>` for the `anthropic-beta` header.``

Note in the runbook that two of these are ambiguous. The 404 is also what a nonexistent model ID gets, and the 400 message is the same for a beta value that doesn't exist.